**Two projects, one question about Managed Agents**

*Question:* I have two things on my list: an agent, and a bulk job that applies the same multi-step cleanup to a huge pile of product listings. My understanding is that Claude Managed Agents suits the first and the second has to use the Messages API. Right?

*Answer:* Half right. Claude Managed Agents is the default surface for building an agent. It is also another way to build a large non-agent job that repeats one step over many items, like your listings, though the Messages API can run that job too. Weigh three conditions first. Managed Agents is in beta. It is not offered on every platform, so confirm that yours has it. It also needs your files uploaded or a GitHub repository mounted.